Picture a product launch that suddenly multiplies an application's `speed: "fast"` calls to Claude Opus 5.5. The `anthropic-fast-output-tokens-remaining` header shows tokens to spare, yet some requests come back with `429`. Being under the rate limit does not rule out that error on Claude Platform when usage has climbed sharply. The mechanism that can produce it is the set of ramp limits that fast mode has of its own.